**My manager asked what we would get for the extra money by picking Claude Opus 5.5 over Claude Sonnet 5.5 for bug-fixing jobs. Is there a number I can quote?**

Anthropic measured about 5 percentage points more tasks solved for about twice the cost. That comes from a 478-problem subset of the SWE-bench Pro coding benchmark, with each model at its default effort level. The defaults differ: Claude Opus 5.5 runs at `medium`, and Claude Sonnet 5.5 runs at `high`. At those settings Opus 5.5 did slightly more work per task than Sonnet 5.5. When you quote the number, say that it pools two runs per setting and that scores on this subset aren't comparable to the public SWE-bench Pro leaderboard.